**How does the Claude API skill know which language my repo is in?**

*I keep seeing Claude give me Go SDK examples without my asking. Is there a setting I turned on somewhere?*

What you're seeing is automatic detection. The `claude-api` skill, an open-source Agent Skill that gives Claude reference material for the Claude API, looks at the files in your project to work out the language. A `go.mod` points to Go, a `requirements.txt` to Python, and a `tsconfig.json` to TypeScript, among other examples. It then loads the documentation that matches. In a project with more than one language, say a Python backend beside a TypeScript frontend, Claude asks you which one applies.